People who work with HR records through Claude should be limited to the data and changes their role already permits. The Darwinbox plugin in the Claude marketplace handles this by running each action under the identity of whoever is signed in, with that person's current Darwinbox role permissions. According to its listing, this rule covers every action taken through Darwinbox's MCP server, whether it views information or changes it.